**Prompt review: two requests to Claude for a client proposal deck**

A colleague asked for comments on the prompts she planned to send to Claude, Anthropic's assistant, for a sales presentation.

*Opening prompt as submitted:*

```
Make me a sales proposal deck.
```

**Comment:** This leaves out the client, the source documents, the slides and the length. A stronger version supplies all four, assuming Google Drive is connected:

```
Build a proposal deck for Midwest Regional Health using their
RFP, our discovery call notes, our competitive analysis and our
standard pricing sheet. Include executive summary, their
challenges, our solution, implementation approach, pricing,
case study, timeline and next steps. About seven slides.
```

*Follow-up as submitted:*

```
Make the executive summary better. I'll open a new chat and
paste everything in again.
```

**First comment:** "Better" gives no direction. The client's RFP (request for proposal) already names what they care about, so ask Claude to borrow that vocabulary, to order the slide around the client's problems, and to respect a bullet limit:

```
Rewrite the executive summary to lead with the three challenges
from the discovery notes, then show how we address each one.
Use the same terms their RFP uses for their goals, and keep it
to four bullet points.
```

**Second comment:** There is no need to start over. A Claude conversation holds its context through many rounds of feedback, so she can stay in the same thread and point back to earlier choices with short instructions such as "use the same layout approach as the challenges slide." Working this way avoids re-explaining and makes each iteration quicker and more consistent with the last.